**Showing examples and output formats inside a skill**

To give examples in a skill's instructions, an author can pair an input with its output:

```markdown
## Commit message format
**Example 1:**
Input: Added user authentication with JWT tokens
Output: feat(auth): implement JWT-based authentication
```

When the examples already contain "Input" and "Output", a slightly different layout may be wanted. To fix the shape of a result, the author can write "ALWAYS use this exact template:" and follow it with the required headings. Imperative phrasing is preferred for instructions. Together these make up the "Writing Patterns" in skill-creator, a skill in the anthropics/claude-plugins-official repository.